**Reading up on safety before applying for Claude Mythos 5.1**

Access to Claude Mythos 5.1 (`claude-mythos-5-1`) requires verification, and an organization requests it by applying to the Anthropic verification program that covers its use case. While preparing that application, the organization may want to read how the model fared in safety evaluations. Those evaluations are published together with the ones for Claude Fable 5.1, which is the same model. The document that holds them is the combined Claude Fable 5.1 and Claude Mythos 5.1 system card, located at https://www.anthropic.com/claude-fable-5-1-mythos-5-1-system-card.